The customer's form gives one box for the cause of a defect, but a manufacturing engineer's investigation has a front-runner with some evidence against it. She is unsure how much doubt belongs in the box.

That box is D4 (Root cause) of the 8D, the eight-discipline problem report. The root-cause-capa skill in Anthropic's Claude for Manufacturing plugin tells Claude to write D4 as the leading candidate with its ranking and contradicting evidence intact. It is to resist flattening the ranked candidates into a single confident answer merely because the form seems to want one.

Where the leading candidate is not clearly ahead, D4 says so and names the test that would settle it. The skill's reference explains that a customer who reads a stated confidence and a verification plan is being told the truth about where the investigation stands.